Admin API endpoints for project tags, available in beta to eligible Claude Enterprise organizations, read and set cost-reporting labels such as `cost_code` on claude.ai projects. They work with classic projects, which bundle chats, and with projects in the new projects experience, each of which is one ongoing conversation. Archived projects work too, with tags that stay both readable and settable. Some projects fall outside this coverage and produce a `404` error, among them deleted projects and projects protected with trusted devices.